Meetings, Users, Accounts, Groups, Reports, Webinars, H.323 Devices and IM Groups are the eight Zoom API areas that a developer can expect to find in a spec file published by Zoom. The Zoom plugin for Claude, in its OpenAPI reference in the anthropics/knowledge-work-plugins repository, points out that Zoom has 600+ endpoints in total and that these areas amount to a small subset. They mark the limit of what Zoom's official OpenAPI specifications cover.